**Claude for Microsoft 365 and Claude for Google Workspace for advisors**

Claude for Microsoft 365 lets financial advisors use Claude inside Excel to pull custodian and portfolio data into a review, update plan assumptions without breaking formulas, and build proposal or cash-flow models from scratch. It also supports PowerPoint, Word and Outlook. Claude for Google Workspace is accessed through a side bar in Google Docs, Sheets and Slides, where it brings in account history, live numbers and data directly from a firm's sources.